A data engineer wants to know what a teammate's recommended Claude Code plugin contains and how many tokens it will add to each session. So far he has been opening the plugin's folders by hand and guessing.

One command answers both questions. Claude Code 2.1.139 (May 11, 2026) added it:

```
claude plugin details <name>
```

It showed the plugin's component inventory together with its projected per-session token cost. He replaces `<name>` with the plugin's name. Three days later, version 2.1.142 (May 14, 2026) extended the output so that the command also showed the LSP servers a plugin provides, and the `/plugin` details pane gained the same information. To see those LSP servers in either place, he needs 2.1.142 or later.